Seeing the effect of an edited prompt, skill or memory seed requires a new session, because a running session holds on to whatever it began with. The edit itself is picked up when the dashboard reruns or `check.py` runs again: prompt edits yield a new agent version, skill folder edits yield a new skill version, and edits under `memory-seed/` produce a freshly seeded store. This behavior is described in AGENTS.md for Anthropic's "Ship Your First Managed Agent" workshop on Claude Managed Agents.